`sources.enabled` reports the settings level that `enabled`, the Boolean for whether Claude is on, comes from in the `anthropic_beta_claude_tag_slack_workspace` resource of the Anthropic Terraform provider. It has six nested attributes, all read-only: `default`, `slack_channel`, `slack_default`, `slack_grid_channel`, `slack_parent_channel` and `slack_workspace`.